**Tighter billing control in exchange for a single point of failure**

You can arrange for nothing except a customer's own access token to bill them in Linked billing (Claude Platform OAuth beta). The price is that refreshes must keep running: if someone clears the default workspace, turns off **Offline access**, or halts refreshes in another way, requests fail for every customer as each access token expires. Wait until every customer's requests are sent with their own token before making this change, which is done by turning off operator-only authentication, the default that lets your operator service account bill without a customer token.